Priya, a data analyst, wants an explanation of what changed in her cleaning script. Her habit is to copy the changed lines from the terminal and paste them into her next message to Claude Code.

The diff dialog can attach the diff for her. In Claude Code's classic renderer she does the following:

1. Run `/diff` to open the dialog above the prompt.
2. Stay in the `Current` view, which shows the working tree. If a turn view such as `T2` is selected in the `source` picker, switch back to `Current`.
3. Select the script with Up and Down, then press Enter to open its diff.
4. Press Tab until the `ask` button is highlighted.
5. Press Enter.

That file's diff is now attached to her next prompt, so she can type her question about it and send it with nothing pasted.